**Q: I allowed every Anthropic domain through our firewall, yet people signing in to Claude Desktop get "couldn't verify your browser". I thought Anthropic's hosts were all the app needed?**

They aren't quite enough. Claude Desktop also relies on third-party hosts for browser checks, whether you use the broad wildcard list of Anthropic hosts or the narrower one.

* **`hcaptcha.com` and `*.hcaptcha.com`** serve the hCaptcha check at sign-in. Blocking them can make sign-in fail with the message you're seeing.
* **`challenges.cloudflare.com`** serves the Cloudflare checks that claude.ai can show before a page loads, the sign-in page included. With this host blocked, the check doesn't finish.

Allow all three entries. Separately, Artifacts can load fonts and JavaScript libraries from third-party hosts as well.